Wei is a platform engineer whose company works with Google Cloud and writes its tooling in Ruby. He is filling in a table of which SDK version each planned integration needs. Two rows are still blank: data settings that Google manages, and records from compliance reviews.

Both rows point to Anthropic Ruby SDK 2.14.0, released on 2026-11-24. That version added Google-managed data controls in two places: for Google Cloud projects and for user profiles. It also added support for compliance review cases, notices and items.

Wei can write 2.14.0 as the minimum version for both rows. A service pinned to 2.13.0 or earlier predates these additions and has to be upgraded before it can use them through the Ruby SDK.